The project plan for a cruise operator's internal activity dashboard allots two weeks to "staged rollout, one brand at a time". The company is on Claude Enterprise, each brand has its own linked organization, and the developer assumed every brand's admin would switch on event recording separately.

Those two weeks shrink to one action. The dashboard depends on the Compliance API, and in Claude Enterprise the primary owner enables it for every linked organization at once. The developer replaces the staged rollout with a single request to the primary owner and prepares the dashboard for all brands together.

Who acts differs in other setups: under Centralized Management it is a parent organization owner. Timing is worth settling early, because recording in the Activity Feed, the log of who did what and when, is not retroactive.